Volunteers at an animal shelter approve what an agent posts to pet-adoption sites. One prompt displayed garbled, reordered text copied from a listing page, and the volunteer couldn't tell what she was allowing.

The agent uses the Python SDK's browser toolset (beta) with `claude-fable-5-1`, and the prompt comes from its `confirm` callable. A person approving a call should see the member (the action's name), the page's URL, and the call's input. Both the URL and the input can carry text from the page, so every character outside printable ASCII in them needs escaping before display:

```python
import json

def shown(value: object) -> str:
    return json.dumps(value, ensure_ascii=True, indent=2)

# inside confirm(context)
page = context.tab_url
detail = shown(context.input.to_dict())
where = shown(page) if page else "a tab with no URL"
question = f"Allow {context.member} on {where}?\n{detail}"
```

The fallback string covers a tab without a URL.